**A scheduled job that picked up extra connections**

Jamal manages a small product team and wants a summary of open pull requests prepared every Monday. He sets the job up from Claude Code to run in the cloud. He asked for nothing beyond the summary, so he wants to know if the new job ended up connected to other services.

The `/schedule` command reports this. Claude Code 2.1.317 (November 3, 2026) added a warning to `/schedule` for the case when a new cloud scheduled task gets connectors the user did not ask for. The warning also says how to remove them.

Jamal reads what `/schedule` prints after it creates the task. If the warning appears, he follows its removal instructions for the connectors he does not want. The warning was added for newly created cloud scheduled tasks.